Quick, exploratory questions about a person's data can be answered with a dashboard that shows charts and numbers taken from that data. Among the named kinds of artifacts that Claude provides for common work, one is best suited to this kind of dashboard, and it requires a paid plan. It is called Claude Data.